Two email addresses count as the same in Sign in with Claude, a beta service, only when they are identical in full after A to Z, and nothing else, is lowercased in each. Dots stay, and so does any text following a `+`. A looser match could let a user into another person's account. Before allowing an authentication library to link accounts by email address, confirm that it applies this comparison and all the other account-linking rules; if it doesn't, don't let it link.